**Testing that a runner pod cannot reach its own node**

A self-hosted Claude Code runner inside a pod or container should be unable to connect to the machine hosting it. To test this, wait until the pod or container is up, then collect the node's or host's addresses without prefix lengths, taking in all of its IPv6 addresses other than `::1`, and add one open port at the end. Repeat this ahead of each run. The list goes into the `NODE` value of `egress-check.sh`, the egress check script for the self-hosted Agent Proxy (public beta), which tries each address:

```bash
for a in ${NODE% *}; do blocked "node or host at $a" "$a" "${NODE##* }"; done
```